The `id_marker` key in the `server` section (`server.id_marker`, or `CMA_SERVER__ID_MARKER` in the environment) shapes the IDs that a self-hosted Claude Managed Agents server creates. It controls the text right after each ID's prefix. Its default, `local`, produces IDs such as `sesn_local_01…`. The value `none` produces `sesn_01…`, which is the form used on the hosted service.

```yaml
server:
  id_marker: none
```